One system records times in local time, another names users by email address, and a third has a column called "src2" that nobody can explain. A data engineer asked to prepare these logs for an AI agent does not know where to begin.

Michael Moore's Anthropic article "Seven security projects for defenders to start now" (December 2026) lists what makes security logs easy to understand and analyze:

- Normalize events to a common schema such as OCSF, when possible.
- Synchronize clocks and record events in UTC.
- Use consistent identifiers for users, hosts, and workloads.
- Document what each field means.

Moore gives a reason for the last item: "An agent, like a new analyst, may draw the wrong conclusion from an undocumented field." So the engineer should find out what "src2" holds and write it down, alongside moving timestamps to UTC and settling on one user identifier.